**Design note: two routes into Claude Enterprise treat skills differently**

People can arrive in a Claude Enterprise organization by different migrations, and a rollout plan should account for what each one keeps.

**Personal-account migration through a domain claim.** When an administrator claims the company's email domain, employees who hold personal Claude accounts on that domain move into the organization one by one. Each can bring conversations and projects or start fresh, but neither option carries custom skills across. Members must export the skills they care about before they migrate. Connected apps lose their authorizations in the move; every app has to be connected again from the new organization account, and custom connectors have to be added back there, within whatever the organization's policy permits.

**Whole-organization migration from Claude Team to Claude Enterprise.** Here the members' skills are kept. They become visible again after an administrator re-enables them, so the plan should assign that step to an admin.

Timing matters most for the domain claim, because turning it on is permanent and there is no reversal. Instructions to export skills therefore belong in an announcement sent before the claim. Members also receive a reminder of their migration deadline, both in their email and within the product.

The help center articles "Move your personal Claude account to a Team or Enterprise organization" and "Migrate your organization from Team to Enterprise" cover the two routes in detail.